**Q: Why does OpenShell's advisor guide push L7 rules for REST APIs, and which proposals get through without a person looking?**

The OpenShell Policy Advisor guide from v0.1.2 prefers L7 REST rules, which name a method and a path, for REST APIs because the gateway's prover can then describe the change precisely: which method was added on which path.

Proposals against hosts where no credential is in scope can auto-approve, but auto-approval is opt-in. It works only when the `proposal_approval_mode` setting is `auto` and the prover finds nothing new. The default is `manual`, which sends proposals to human review. A reviewer can enable it for one sandbox:

```
openshell settings set <name> proposal_approval_mode auto
```

Any credentialed reach or capability change goes to human review, which the guide says is by design.